A task budget is not refreshed when the client returns `tool_result` blocks. Under this Claude API beta (header `task-budgets-2026-03-13`), the budget covers one agentic turn, and resolving the model's tool calls is part of that turn. Extra user content in the same message makes no difference, so this message continues the current turn and its budget:

```json
{
  "role": "user",
  "content": [
    { "type": "tool_result", "tool_use_id": "toolu_01", "content": "<npm audit output>" },
    { "type": "text", "text": "Also check the Dockerfile." }
  ]
}
```